Three steps take a Python project from nothing to a first reply from Claude in Amazon Bedrock (`bedrock-mantle`): install the SDK with Bedrock support, build a client for a region, and create a message. Installation is `pip install -U "anthropic[bedrock]"`, and the remaining two steps look like this:

```python
from anthropic import AnthropicBedrockMantle

client = AnthropicBedrockMantle(aws_region="us-east-1")

message = client.messages.create(
    model="anthropic.claude-opus-5-5",
    max_tokens=1024,
    messages=[{"role": "user", "content": "Hello, Claude"}],
)

print(next(block.text for block in message.content if block.type == "text"))
```

The method that sends the request is `client.messages.create`, and the client class behind it is `AnthropicBedrockMantle`.